Late on a Friday, an operations manager types a vague message about "getting the new client's wallets sorted" and wonders what Claude will do before any work begins.

If the `tres-onboarding` skill of the TRES Finance plugin for Claude Code is in play, it tells Claude to do three things before the pipeline starts. First, Claude confirms intent, since the user must have explicitly asked for a full onboarding. For an ambiguous request like hers, the skill supplies the question: "Are you looking to run the full onboarding flow for a new entity, or do you just need help with a specific step (like uploading wallets or validating balances)?" Second, Claude collects context about the entity. Third, Claude shows the 8-step roadmap as plain text in the chat so that she knows what to expect.